Steps are missing from the middle of some transcripts in a grant-proposal drafting tool, yet the error logs are clean. The gaps line up with moments when the server's connection to the agent dropped and a retry opened it again.

The event stream of a Claude Managed Agents session uses SSE (server-sent events), and SSE has no replay. A re-opened stream starts from "now," so any event emitted between the drop and the reconnect is missed without an error being raised.

Two additions close the gap. On reconnect, the client fetches the full event history with `events.list()` (in the TypeScript SDK, `client.beta.sessions.events.list(session.id)`) before it consumes the live stream. It also dedupes on event ID, keeping a set of IDs already handled, so that an event present in both the history and the live stream reaches the transcript only once.